A developer building an internal tool wants to see how a reusable prompt can accept whatever industry name a colleague types. The `/market-trends` slash command in the research-agent demo of anthropics/claude-agent-sdk-demos shows the pattern. Its file, `research-agent/.claude/commands/market-trends.md`, starts like this:

```markdown
---
description: Research current market trends in a specific industry or domain
argument-hint: "<industry or domain>"
---

Research current market trends in: $ARGUMENTS
```

The block between the dashed lines is frontmatter, and it sets two fields: `description`, which says what the command does, and `argument-hint`, which names the kind of input expected. The prompt proper begins on the first line after it. There, `$ARGUMENTS` is the placeholder that stands for the industry or domain, so one file serves any sector the colleague names.